**API calls still going through after a key was revoked**

*Q: Revoked our customer-managed key 25 minutes ago as a drill. Calls to that Claude Platform workspace still succeed. Bug?*

That's within the expected window. A customer-managed key (CMEK) is the encryption key you keep in AWS KMS, Google Cloud KMS, or Azure Key Vault and attach to a workspace. On Claude Platform, requests to the workspace start failing up to an hour after you revoke or disable that key, so success at 25 minutes is normal.

Check one condition as well: this timing applies once the key has taken effect on the workspace. If you attached the key to a workspace that was already serving traffic, taking effect can need up to a day.